**Turn-scoped system messages**

A turn-scoped system message is a Claude API system message marked `clear_at: "next_user_message"`, used for a reminder that concerns a single turn. It has to be left in the transcript on later requests. It replaces injecting a reminder and deleting it on the next request, a pattern that breaks the prompt cache. Model support matches mid-conversation system messages: Claude Opus 4.8, 5, 5.5 and 5.6, Fable 5, 5.1 and 5.2, Mythos 5, 5.1 and 5.2, Sonnet 5.5 and 5.6, and Haiku 5.5. Unlike those messages, it needs the `mid-conversation-system-clear-at-2026-08-21` beta header.